**Calling `interrupt()` on the `Query` object (TypeScript Agent SDK)**

The `Query` object is what `query()` returns in the TypeScript Claude Agent SDK, and its `interrupt()` method stops Claude's current response while the session stays open. To use it, pass an async generator of user messages as `prompt`, save the returned object in a variable, and iterate that variable with `for await`. This code, where `messages()` is the generator, interrupts three seconds after the session starts:

```typescript
const conversation = query({ prompt: messages() });

let responses = 0;
for await (const message of conversation) {
  if (message.type === "system" && message.subtype === "init" && responses === 0) {
    setTimeout(async () => {
      await conversation.interrupt();
      console.log("Interrupt sent");
    }, 3000);
  } else if (message.type === "result") {
    responses += 1;
  }
}
```